**`exclude_deleted_users`**

`exclude_deleted_users` is an optional boolean on `GET /v1/organizations/analytics/usage`, a beta Claude API endpoint. It defaults to false and requires `group_by[]=actor`. When true, it omits rows whose `actor` is a `user_actor` with `deleted: true`. Rows for other actor types, and rows whose `actor` is null, are always kept. A page may contain fewer than `limit` rows, so paginate with `has_more` and `next_page` as usual.

```
group_by[]=actor&exclude_deleted_users=true
```